The Conquest MCP Server, which connects Conquest's financial advice engine to Claude, has three plan-authoring tools: `get_plan_authoring_context`, `get_plan_authoring_current_data` and `get_plan_authoring_entity_instructions`. Alongside them it offers two further tools, `get_conquest_context` and `get_service_health`. All five are counted among the 21 tools named on the server's listing in the Claude marketplace.